Should a service that only saves finished text to a database bother receiving it piece by piece? A craft marketplace's Python backend writes product descriptions with Claude Opus 5.6, and its developer assumes that incremental delivery matters only for chat screens.

For Claude API requests in Python, the best practice is to default to streaming anyway, including when only the complete response is wanted. Streaming gives timeout protection, and it costs no event-handling code: the SDK's `messages.stream()` helper accumulates the reply, and `.get_final_message()` returns it whole.

```python
with client.messages.stream(
    model="claude-opus-5-6",
    max_tokens=64000,
    messages=[{"role": "user", "content": "Describe this hand-thrown mug"}]
) as stream:
    message = stream.get_final_message()
```

The habit also avoids a known failure. The SDK raises `ValueError` for a non-streaming request with a large `max_tokens` that it estimates will exceed about 10 minutes.